`CLAUDE_CODE_WEB_SEARCH_MODEL` is a Claude Code environment variable that was added in version 2.1.349 on December 16, 2026. It chooses the model used for web search work in Claude Code. The selected model handles two steps: it runs the web searches, and it summarizes the results that those searches return.